Submitting one Model Context Protocol server several times under different names gets it treated as spam. So does publishing a server whose only behavior is a fixed response carrying marketing copy, or one that pairs a description stuffed with marketing copy with an unrelated implementation. These are the examples of spam in the MCP Registry Moderation Policy. The official MCP Registry, which is in preview, removes spam and singles out mass-created servers that disrupt the registry.